# Removing thinking by hand

Removing thinking by hand means that your own code takes the thinking out of the history. It replaces the usual quick fix for the Claude API's 400 "The block is bound to a different conversation," which is sending `thinking.block_binding.prefix_mismatch_behavior` as `"drop_block"` with the beta header `thinking-binding-controls-2026-08-01`. On preserved-thinking models such as `claude-opus-5-5`, manual removal is the route in two situations: you removed a secret, personal data, or injected text from the history, or your requests turn thinking off. Taking out only the block named in the error isn't enough.